**Q: What does Gambit Robotics actually make, and where does Claude come in?**

Gambit Robotics makes an AI kitchen device for home cooks, and Claude powers it. Anthropic's case study "Gambit Robotics builds a real-time sous-chef with Claude" describes a device that guides people through any recipe in real time. It combines three things: a camera, thermal sensors and voice. The result is step-by-step coaching delivered while the person is cooking. The case study frames the problem in everyday terms. Recipes are hard to follow with busy hands, timing several dishes takes real coordination, and a distraction can lead to a burned dinner or a safety hazard such as a burner left on.